`sessions.create()` is the call that a Claude Managed Agents application makes on every invocation. Its `agent` argument, written schematically as `sessions.create(agent={type:..., id: ID})`, points at an agent that already exists. The ID comes from an earlier, one-time `agents.create()` step whose `agent_id` was saved to config, an environment variable or a database. The Python SDK also accepts the saved ID directly:

```python
session = client.beta.sessions.create(
    agent=AGENT_ID,  # loaded from config, env or db
    environment_id=ENVIRONMENT_ID,
)
```